# Glossary: async tools on the Claude Messages API

Async tools let an application answer a slow tool call at once and deliver the outcome later while Claude keeps working. They need no beta header of their own. Five terms describe the feature.

**Running result.** A `tool_result` block with `status: "running"`. Sent as a call's first result, it's the only thing that makes the call async. A first result without a `status` is final, even if its `content` says "still working", and the call then accepts no late results.

**Late result.** A further `tool_result` block that carries the `tool_use_id` of the earlier call.

**Wait call.** Claude's use of the wait tool, which the application declares in `tools` with `type` `wait_20261101` and `name` `wait`. It arrives like a call to any tool that the application runs: the response has `stop_reason: "tool_use"` and contains a block such as this one.

```json
{ "type": "tool_use", "id": "toolu_02", "name": "wait", "input": { "timeout_seconds": 120 } }
```

**Hold.** The period in which the application leaves a wait call unanswered. Claude's response has already come back, so no connection is kept open. A hold finishes at whichever of three events happens first: a running call has a result to send, the user writes a message, or the time limit passes.

**Wait answer.** The ordinary `tool_result` block that responds to the wait call. It can't be a running result. It belongs in the next `user` message, beside any late results:

```json
{
  "role": "user",
  "content": [
    { "type": "tool_result", "tool_use_id": "toolu_02", "content": "A result arrived." },
    { "type": "tool_result", "tool_use_id": "toolu_01", "content": "Build 88 passed." }
  ]
}
```